The coach running a youth swim club's parent-messaging assistant wants a score chart, and her developer plans to get it by editing the generated eval report by hand. In the Claude API eval and hillclimb workflow, where variants are tried round by round against an eval set, the report builder's `report.html` stays the deliverable. A chart that it does not show belongs on a separate page.

That page is one self-contained static `.html` file with its own name, for example `score-chart.html`, and never `report.html`. It goes in the flow directory, which the built-in layout puts at `.claude/hillclimb/<flow>/`, and the script that builds it sits beside it. If the inputs review comes first and the directory does not exist yet, the developer creates it. The page covers what the coach asked for and links to `report.html` for the rest.